**How can I see every matter I've set up in the corporate-legal plugin, including which one is active?**

Run `/corporate-legal:matter-workspace list`. This subcommand, part of the corporate-legal plugin in Anthropic's claude-for-legal repository, has Claude enumerate `matters/*/matter.md` and pull each matter's status from the file's front-matter or first few lines. The result is a table with these columns:

| Slug | Client | Matter type | Status | Opened | Active |
|---|---|---|---|---|---|

A slug is the matter's short folder name, lowercase with hyphens, such as `acme-msa-2026`. An asterisk (`*`) flags the matter that is currently active. Closed matters stored under `_archived/*` appear beneath their own "Archived" heading when any exist.